A developer building a grant-writing assistant expects users to leave a draft and return days later. She has begun writing a script that copies the agent's working files elsewhere before its pod disappears and restores them on the next message.

Self-hosted Claude Managed Agents on Kubernetes already keeps those files. By the Helm chart's defaults, each session has a 10 GiB volume for `/workspace`. The volume stays after the session's sandbox pod goes away, so the session's next message finds its files. The restore script isn't needed for that case.

The volume does have an end. The dispatcher, the component that gives each session its sandbox pod, frees it when the session is archived, deleted or ended by an error. Idle volumes can also be removed if `dispatcher.retentionDays` is set; its default, `0`, leaves that off.